First impressions matter, and that is the stated reason why a first meeting with a brand new prospect is prepared with full research. Claude is told to cover two things in full for such a meeting: the contact and the account. This instruction is one row of the research depth table in the briefing guide for weekly-prep-brief, a skill of the Common Room plugin published in Anthropic's knowledge-work-plugins repository.